**Filing a Claude Code accessibility bug. What details should go in it?**

Describe your setup with these items:

1. Your operating system.
2. The terminal application you run Claude Code in.
3. The name of your assistive technology, such as NVDA or VoiceOver.
4. The version of that assistive technology.

File the report on the Claude Code issue tracker at https://github.com/anthropics/claude-code/issues, and mention the assistive technology in the title as well. A report from an NVDA user might say that it happens on Windows in Windows Terminal, then give the installed NVDA version number. The same details apply whether the trouble involves a screen reader, a magnifier, or the terminal.